**If I spend usage credits after hitting my Claude limit, does that push back my reset or restart the clock?**

Neither. Usage credits, which let Pro, Max, and Ultra subscribers continue at pay-as-you-go pricing once included usage is used up, have no effect on when plan limits reset. If your Claude plan has a session limit, it still resets every five hours. Weekly limits still reset once a week, and that includes the separate Fable weekly limit on Max and Ultra. The schedule is the same whether you use credits in the meantime or not.